**Q: Wrapping an array in an object seems harmless to me. Why did MCP bother allowing arrays in tool results?**

SEP-2106, the Model Context Protocol (MCP) proposal created on 2026-01-06, gave three reasons against the object-only rule for `structuredContent`, the field holding a tool's JSON result. The rule added unnecessary nesting to responses, it conflicted with common REST API patterns, and it prevented array responses from being validated directly by a schema. The proposal illustrated this with a weather tool whose hourly forecasts are naturally a list:

```json
[
  { "hour": "09:00", "temp": 68, "conditions": "sunny" },
  { "hour": "10:00", "temp": 72, "conditions": "partly cloudy" }
]
```

Under the old rule that response was impossible without a container object around it.